# Escalation triggers and severity in the customer-escalation skill

The customer-escalation skill is part of Anthropic's customer-support plugin in the anthropics/knowledge-work-plugins repository. It turns a support issue into a structured brief for engineering, product or leadership, and it sorts the reasons to escalate into six categories: Technical, Complexity, Impact, Business, Time and Pattern.

Two categories concern the problem itself. A **Technical** trigger is a confirmed bug that needs a code fix, a needed infrastructure investigation, or data corruption or loss. A **Complexity** trigger arises when support cannot diagnose the issue, lacks the access it requires, or faces a custom implementation.

Another two concern what is at stake. **Impact** covers multiple customers affected, a production system down, data integrity at risk, or a security concern. **Business** covers a high-value customer at risk, a breach of the service level agreement (SLA) that is imminent or has occurred, or a customer asking for executive involvement.

The remaining pair look at history. **Time** applies when an issue is open beyond its SLA, the customer has waited unreasonably long, or normal support channels aren't progressing. **Pattern** applies when 3 or more customers report the same issue, when a supposedly fixed issue recurs, or when severity increases over time.

An escalated issue also receives one of three severity levels, each with a time frame:

- **Critical** means production down, data at risk, a security breach, or multiple high-value customers affected, and it needs immediate attention.
- **High** means major functionality broken, a key customer blocked, or an SLA at risk, and it needs same-day attention.
- **Medium** means a significant issue with a workaround and important but not urgent business impact, and it needs attention this week.